**Design note: two kinds of permission in one Claude Enterprise custom role**

A custom role on the Claude Enterprise plan can contain capabilities and admin permissions. The two are evaluated by different rules, which matters when you predict what a member set to "Custom" can do.

*Capabilities* are product features. A role grants or restricts things such as Claude Code, Claude Cowork, unified Claude, chat, and web search, along with connectors the organization has added, Google Drive and Slack being examples. Granting a capability in a role does not settle the question, because the role is the third of four levels in a precedence chain: platform-level overrides come first, then the organization-level setting, then custom role permissions, and finally the user-level setting. Whichever level is most restrictive decides the outcome.

*Admin permissions* give access to administrative areas. A role can open billing, identity, or privacy to someone without promoting them to Owner, or it can use the Owner access permission to grant the complete set of an Owner's admin permissions. These grants stand outside the precedence chain. No organization-level toggle gates them, and neither do the member's own settings. If the member's custom role includes the admin permission, the member has that access.

Consider a role that grants both web search and billing access. Turning web search off for the organization removes it from every holder of the role, while their billing access remains. For an admin permission, the role's contents are the thing to examine, since there is no organization-wide switch above it.